While reading a Claude Code debug log, a backend developer named Omar spots an entry called `cc-plugin-sec-default` that he never installed. He looks for a way to disable it and wants to know what the code does.

That entry is the Claude Code built-in guard, a policy mod named `sec-default@builtin`; `cc-plugin-sec-default` is the name it uses in the debug log. A mod is a plugin that runs code inside Claude Code. Where the guard loads, such as on a machine with managed settings, Claude Code places it ahead of every mod a user installs. Omar won't find an off switch, because users can't turn the guard off. He can read its code, though: the source is public in the `mods/sec-default` directory of the `anthropics/claude-code` repository on GitHub.